**Lab Exercise: Scan an Eval Case Set, Then Sample It (Python)**

You have 300 test cases for an eval of a Claude API application. Its harness and grader can be read end to end as code, but the cases are too numerous for that. Case audits therefore come in tiers: a script over everything, a close read of a sample, and, for sets beyond a few hundred items, one model call per case. This exercise covers the first two.

**Part A: the full-set script.** The starter code assumes fields named `prompt`, `gold` and `label`; adapt them to your schema.

```python
from collections import Counter

def scan(cases):
    fields = ("prompt", "gold", "label")
    prompts = [c.get("prompt") or "" for c in cases]
    return {
        "exact_duplicate_rate": 1 - len(set(prompts)) / len(prompts),
        "label_balance": Counter(c.get("label") for c in cases),
        "prompt_lengths": sorted(len(p) for p in prompts),
        "gold_lengths": sorted(len(c.get("gold") or "") for c in cases),
        "missing_fields": Counter(f for c in cases for f in fields if f not in c),
    }
```

It already reports exact duplicates, label balance, the length distributions of prompts and expected answers, and missing-field counts. Add the three remaining items: a near-duplicate rate, a schema validity test, and a list of obviously malformed rows. The finished script is cheap and exhaustive, and it surfaces skew, duplicates, truncation and broken rows at any set size.

**Part B: the sample.** Select between twenty and fifty cases. If cases carry tags, stratify across `tags[0]`; if not, pick uniformly at random. Apply the per-case quality checks to the sample, such as whether the success criteria are unambiguous. Then ask the eval's owner to read a handful of raw cases too, since a second pair of human eyes catches things no checklist does.